# Design note: allocating Claude token usage by cost code with tags

**Goal.** Report token usage per cost code through the Claude API's beta endpoint `GET /v1/organizations/analytics/usage`, called with an Admin API key or a `read:analytics` key. Organizations with HIPAA readiness enabled cannot use it.

**Mechanism.** In addition to its 5 dimensions, `group_by[]` takes up to 5 tags that do not count toward those dimensions. There are two kinds, sharing the limit of 5: claude.ai Project tags, written `tags.claude_project[<key>]`, and `tags.claude_apps[<key>]`. Bucket widths of "1h" or "1m" reduce the allowance to 1 tag.

```
GET /v1/organizations/analytics/usage
  ?starting_at=2026-03-01T00:00:00Z
  &ending_at=2026-03-08T00:00:00Z
  &group_by[]=tags.claude_project[cost_code]
```

**Choosing the kind.** A `tags.claude_apps[<key>]` tag also describes usage outside Projects: where usage has no `claude_project_id`, it shows the chat or session's value. Otherwise it shows the Project's value, or null if the Project lacks one for that key. A value set on a chat or session while it is in that Project may or may not count, so the design does not depend on it.

**Range limits.** Tag grouping inherits the date-range limits of the `claude_project_id` row field. For those limits, a single `tags.claude_apps[<key>]` key counts as grouping by Project. Next to `claude_project_id`, it needs daily buckets or none. Next to a Project tag or a second `tags.claude_apps[<key>]` key, it counts as another dimension for the date limits, though not toward the 5.

**Exclusions.** Tags cannot be mixed with `group_by[]=rbac_group_id` or `rbac_group_ids[]`. Grouping by one returns a 400 for a parent organization's API key or where the organization can't use these tags.

**Narrowing.** `claude_project_ids[]` restricts a report to exactly matched Project IDs (`claude_proj_...` or `chan_...`). Usage outside a Project never matches it.